The Bash tool in Claude Managed Agents (beta) lets Claude run shell commands inside the sandbox, the place where a session does its work. Alongside it, the file operations tools offer five actions on files in that sandbox: read, write, edit, glob and grep. Both are built in to the harness. The sandbox itself is set by the session's environment, which specifies either an Anthropic-managed cloud sandbox or a self-hosted sandbox on your own infrastructure.